**Q: I stopped Claude with Esc and a little popup said `type a message to continue`. I have some mods installed in Claude Code. Are they related?**

They can be. In an interactive Claude Code session, the `type a message to continue` toast can appear when certain mod calls are refused after you interrupt a turn. The calls in question are:

- `$.session.send` to a subagent that has finished, or to an agent team teammate
- `$.tool.call` of Bash with `run_in_background: true`, Monitor, or CronCreate

Once you stop a running turn, a mod's calls that start new work stay refused until your next input, such as a message at the prompt. Claude Code doesn't replay the refused call afterward; the mod has to make it again from a `turn.complete` hook. This interruption handling for those calls requires Claude Code v2.1.304 or later.